**Skills listed by the In-Meeting Apps guide**

The In-Meeting Apps guide, part of the Zoom plugin in Anthropic's `knowledge-work-plugins` repository, names three skills needed to build Zoom Apps that run during meetings. The primary one is `zoom-apps-sdk`. Authentication is covered by `oauth`. The third, `zoom-rest-api`, handles server-side API calls and is marked optional, so an in-meeting app can be built with only the first two.